Gabriel is writing a parser for the optional capabilities attached to an enterprise customer's record, and he must decide how to treat entries that are present, absent or unfamiliar.

In the beta User Profiles API, the `features` map of `BetaUserProfileEfsProgram` holds the features of Enterprise Frontier Safeguards, an Anthropic approval program. Its keys are `data_retention_exemption` (use of models that normally require data retention, without the data being retained), `cmek` (customer-managed encryption keys) and `storage` (customer-owned storage).

Three rules guide the parser. Every feature that the caller's organization may read has a key, whether or not it is approved, so a key's presence does not show approval. A missing key does not mean that the feature is inactive. Anthropic may add features, so an unrecognized key should be ignored. Gabriel displays an absent key as unknown and skips any key he has not seen.